**Watching a subagent write in real time**

To follow a subagent's text while it is being generated in a Claude Managed Agents (beta) multiagent session, connect to the stream of that subagent's thread, using the session id and the thread id in the path, and request previews of `agent.message`:

```
GET /v1/sessions/{sid}/threads/{tid}/stream?event_deltas%5B%5D=agent.message
```

The URL-encoded `%5B%5D` stands for square brackets. The parameter is `event_deltas[]`, the same one used for previews on the session-level stream.